**Could someone paste a full Go `Tools` value for a Managed Agents agent with `auto` permissions and no web at all?**

Here it is, for the `Tools` field of `anthropic.BetaAgentNewParams` in Claude Managed Agents:

```go
Tools: []anthropic.BetaAgentNewParamsToolUnion{{
    OfAgentToolset20260401: &anthropic.BetaManagedAgentsAgentToolset20260401Params{
        DefaultConfig: anthropic.BetaManagedAgentsAgentToolsetDefaultConfigParams{
            PermissionPolicy: anthropic.BetaManagedAgentsAgentToolsetDefaultConfigParamsPermissionPolicyUnion{
                OfAuto: &anthropic.BetaManagedAgentsAutoPolicyParam{},
            },
        },
        Configs: []anthropic.BetaManagedAgentsAgentToolConfigParamsUnion{
            {OfWebFetch: &anthropic.BetaManagedAgentsWebFetchToolConfigParams{Enabled: anthropic.Bool(false)}},
            {OfWebSearch: &anthropic.BetaManagedAgentsWebSearchToolConfigParams{Enabled: anthropic.Bool(false)}},
        },
    },
}},
```

`DefaultConfig` holds the permission policy, and `Configs` has one entry for each web tool being disabled. The `auto` policy requires Go SDK 1.72.0 or newer. With it, a tool call can pause for approval, and your event loop has to answer: `deny` when the run is unattended, and never a blanket `allow`.